Students in a language school's Windows app need one button that tells them which conversation group they were placed in and takes them there. Tomás, who is writing the button, is searching for a room ID to pass along.

He does not need one. In the Zoom Windows Meeting SDK, a regular participant holds the Attendee role, exposed as `IBOAttendee`, which joins the breakout room the participant was assigned to. `GetBoName()` returns that room's name for display. `JoinBo()` joins it, takes no room ID, and returns a bool that says whether it succeeded. The Zoom plugin's breakout rooms example checks first that the attendee pointer is not null.

```cpp
void JoinMyBreakoutRoom(IBOAttendee* attendee) {
    if (!attendee) {
        std::cerr << "[BO] ERROR: No attendee role" << std::endl;
        return;
    }
    const zchar_t* roomName = attendee->GetBoName();
    std::wcout << L"[BO] Your assigned room: " << roomName << std::endl;
    bool success = attendee->JoinBo();
    std::cout << "[BO] Join room: " << (success ? "OK" : "FAILED") << std::endl;
}
```